Nadia, an admin at a marketing agency, stopped staff from approving a linked tool once and for all. Later she notices a nightly recurring job using that tool with nobody clicking anything.

She had turned off Always allow for connector tools in Organization settings. For the new unified Claude experience (Chat and Cowork unified, on Enterprise plans), that stops members from giving a connector tool a standing approval, so Claude asks each time. The setting has two gaps: it doesn't cover scheduled tasks, and it doesn't cover tasks on a member's computer in Automatically approve mode.

Her nightly job is a scheduled task in the cloud. To limit the tool there, Nadia sets its connector policy to Needs approval or Blocked. With Needs approval, scheduled tasks in the cloud may wait for approval or finish without that tool.